**Q: For a custom interface on the Zoom Windows Meeting SDK, my understanding is that the video containers under `ICustomizedUIMgr` are factory-created. Have I got that right?**

A: You have. `ICustomizedUIMgr` is the Level 1 service for Custom UI Mode, and the singleton hierarchy guide in the partner-built Zoom plugin, from Anthropic's knowledge-work-plugins repository, marks all three of its Level 2 objects as factory-created. They are `ICustomizedVideoContainer`, `ICustomizedShareRender` and `ICustomizedImmersiveContainer`. These three are the only entries in the guide's tree that carry the factory-created label. `ICustomizedUIMgr` itself is reached from the global factory functions in `zoom_sdk.h`, alongside `IAuthService`, `IMeetingService`, `ISettingService` and `INetworkConnectionHelper`.